The owner of an online garden shop runs an old PHP storefront and wants an example of a move to Python that was independently confirmed to behave the same.

The code-modernization plugin for Claude Code reports one. On osCommerce (PHP 5, about 44,000 lines), moving to Python and FastAPI, it produced 97 rules (26 critical) and a six-phase plan. For the first slice, the product page, 17,957 tests passed and 17,727 comparison cases against the real PHP files were identical. The architecture review found two high-severity problems, expired specials still being shown and a page request holding a database write lock, and both were fixed with tests that failed first. An independent verification said PROVEN, the plugin's top verdict, and 14 new inputs matched the real PHP. The result covers the product page slice; the plugin's README calls its numbers typical, not exact.